**Printing `impact_results`**

`impact_results` is the list returned by `parallel()`, the helper that runs one prompt concurrently over many inputs, in the Claude Cookbook "Basic workflows" notebook (December 19, 2024). The sample Python, which is not production code, loops over the list and prints each analysis followed by a line of 80 plus signs. `stakeholders` is the list of group descriptions.

```python
impact_results = parallel(
    """Analyze how market changes will impact this stakeholder group.
    Provide specific impacts and recommended actions.
    Format with clear sections and priorities.""",
    stakeholders,
)

for result in impact_results:
    print(result)
    print("+" * 80)
```